Performance Discernment evaluates how an AI behaves within the collaboration process itself. It belongs to the AI Fluency framework, taught in Claude Academy's AI Fluency Framework Foundations course, as one of three types of Discernment, the competency of thoughtfully evaluating AI. A consideration it raises is whether the AI's communication style is effective for your needs.